A skill you made or switched on in the Claude app, or one your organization's owner provisioned, can also be used from the terminal in Claude Code. Sign in to Claude Code v2.1.273 or later with the Claude account where those skills are enabled, and they load. They stay absent if you authenticate with an API key or run Claude Code on a cloud provider like Amazon Bedrock. Claude Code groups the skills that arrive this way under the label "claude.ai sync."